Picture an engineer who starts a long coding task on Claude Fable 5.2, leaves for a meeting, and comes back to one closing message. Every tool call and every file the agent read along the way is unknown to that engineer. This is the usual position of a person reading the result of extended agentic work, and it sets the standard for the model's final report or handoff: the text must stand alone and make sense to someone who never saw the activity behind it.